bunq uses Claude to generate precise structured outputs, such as error-free JSON, that its backend automations depend on. According to Anthropic's customer story about the European neobank, a single JSON formatting error could break entire workflows. For that reason bunq needed more than a chatbot: it was looking for an AI model that combined sophisticated reasoning with the exact structured outputs its automations required.